Gareth configures the static hosting for his team's MCP server description and does not know which cache headers to set. He also noticed that one part of his last test report was skipped.

**Server Card Hosting Checks**, in the MCP Inspector web client since version 2.21.0, covers both points for a Server Card, the static JSON document describing a remote MCP server. Its **Caching** group looks for three things: `Cache-Control` set to `public, max-age=3600`, an `ETag`, and a `304` response when the card is revalidated with `If-None-Match`. A different `Cache-Control` counts as a warning.

The **Consistency** group lists the card's differences from the live connection, and it is skipped when nothing is connected. To fill it in, Gareth connects over Streamable HTTP or SSE and uses **Run hosting checks** in **Connection Info**.